**A Pairing Conversation: First Day With Claude Managed Agents**

*Priya is helping Tomas build a data-cleanup assistant.*

**Tomas:** I was going to begin at `/v1/sessions` and describe the assistant there.

**Priya:** A session needs an agent that already exists, so begin with `POST /v1/agents`. Afterwards you create the session and give it the agent's ID, an environment, which is the template for provisioning its container, and the initial instructions.

**Tomas:** What goes on the agent?

**Priya:** Its capabilities and persona: the model, system prompt, tools, MCP servers and skills. The agent is persisted and versioned.

**Tomas:** Suppose I want to try a stricter system prompt on one run.

**Priya:** A session can override `model`, `system` or `tools`. The change is limited to that session.

**Tomas:** Once the session exists, how do I talk to it?

**Priya:** Through events. A session is stateful, and its conversation is an event stream in both directions. Your code sends events in, and the session produces events out.

**Tomas:** And the status tells me whose turn it is?

**Priya:** Partly. The lifecycle is written `rescheduling -> running <-> idle -> terminated`, and the double arrow marks the pair that a session alternates between. When the agent receives a new event it moves from `idle` to `running`, and when it is done it returns to `idle`.

**Tomas:** So if I ask it to clean one file and then, after it finishes, ask about a second file, I would see two rounds.

**Priya:** Yes. Each request takes it to `running` and back to `idle`, all within the same session.